# Design note: system prompt or user message in a workflow-enabled agent

A team uses Claude Managed Agents to summarize several hundred published reports. Two kinds of input must reach the agent: guidance on when to split up the work, and the addresses of the reports. They belong in different places.

**Enabling the feature.** Dynamic workflows arrived in beta on October 9, 2026, with the `managed-agents-2026-04-01` beta header, and they target work with many pieces. A workflow is a program, written by the agent, that runs many agents in phases and combines their results. The agent's `multiagent` field takes this value:

```json
{"type": "multiagent_20261001", "workflows": {"type": "enabled"}}
```

**Guidance goes in the system prompt.** That is where the developer tells the agent when to start a run, for example: "Start a workflow run when a request involves a large batch of reports." The server then executes the workflow in the background, and `workflow_run.*` events on the session's event stream report on each run.

**URLs go in a user message.** Since October 7, 2026, `web_fetch` in Claude Managed Agents has fetched only URLs that already appeared in the session, a rule that lowers the risk of data exfiltration. A URL found only in the system prompt does not count. Neither does one found only in an attached document, in Claude's own output, or in the output of a tool such as `bash`, `read`, or an MCP tool. Attaching a file of links is therefore not enough: fetching them yields a `url_not_in_prior_context` error result.

**Decision.** The team pastes the report URLs into the text of a `user.message` event. URLs that later show up in a `web_search` result or in a page already returned by `web_fetch` qualify as well.